Sofia built a side folder by hand for risky refactors, with a `.git` file pointing at her main repository's own `.git` directory. When she directs Claude Code to use it as a worktree (an isolated git working directory), she gets `Refusing to use <path> as an isolation worktree`.

Her setup shows the most common cause of this refusal: the directory's git metadata leads back into the main checkout. A `.git` file aimed at the main repository's `.git` directory does this, and so does a `core.worktree` redirect that makes git resolve the working tree to the main checkout.

The folder only looks isolated. A routine command such as `git reset --hard`, run from inside it, would operate on the main checkout and not on the worktree. The error text names the specific problem and its fix.